Ingrid has taken over a support-tools team from a colleague who left few notes. She wants to find out which limits someone set on purpose for the team's workspace and which simply come down from the company.

In the `anthropic_workspace_rate_limits` data source of the Anthropic Terraform provider (public beta), each element of `items.limits` has a `source` attribute showing where `value` comes from. `workspace` means a workspace-level override is stored. `organization` means no override is stored, so the organization's value applies. The `organization` values are listed only when `include_inherited` is `true`, and for them `value` equals `org_limit`, the organization-level figure.

```hcl
data "anthropic_workspace_rate_limits" "support" {
  workspace_id      = var.workspace_id
  include_inherited = true
}

output "origins" {
  value = [
    for i in data.anthropic_workspace_rate_limits.support.items :
    [for l in i.limits : { type = l.type, source = l.source }]
  ]
}
```